Someone who wants an AI agent such as Claude to work on computer vision can link that agent to Roboflow through a plugin. The Claude marketplace lists this plugin under the name Roboflow, at the address claude.com/marketplace/plugins/roboflow. Three verbs summarize it in the tagline on that page: "Build, search, and run computer vision with Roboflow."